Step 2 of send mode in the ip-legal takedown skill (Anthropic's claude-for-legal repository) identifies the infringing material and its location for a DMCA notice. It collects the platform or service provider, such as YouTube, GitHub or a web host, along with specific permalink URLs. It asks for a description of the material and how it infringes, whether as a verbatim copy, a substantially similar work or a derivative. It also asks for screenshots or other evidence preserved with the timestamp and URL visible. A single notice can cover several URLs if all are from the same service.